**When a plugin's ask survives at the classifier**

A person's plugin in Claude Code gets its ask kept if auto mode's classifier returned no verdict, provided that no host answers the ask and no ceiling caps the tool. Against a deny, the ask loses; a block held this way proceeds as the classifier's own, without the ask being retained. The plugin cannot reword what a built-in or the organization decided, although a deny of its own remains. These outcomes are the sec-default mod's rules for the `tool.judge` event.